A marketing studio generates ad copy with Claude Fable 5.1 and has Claude render charts and short audio clips by running code. The product lead asks an engineer to estimate the work of getting provenance marks onto this output.

Claude Platform already applies two kinds of marking. Text that Claude Fable 5.1 or Claude Mythos 5.1 generates carries Anthropic's text watermark. Files get a different mark: supported image, video, and audio files that Claude produces through the code execution tool carry C2PA Content Credentials when they are retrieved through the Files API on the Claude API.

Neither kind needs a change to requests or to response handling. The engineer only has to confirm that the conditions hold. The copy must come from one of those two models, and the media must be of a supported type, created through code execution, and fetched through the Files API on the Claude API.